**My status widget is accurate until someone hits our interrupt button, then it drifts. What am I missing?**

Interrupts are the case where Claude Managed Agents (beta) workflow run events can go quiet. A workflow run is the background execution of a program the agent wrote. When a run pauses after an interrupt, `workflow_run.status_idle` might not be sent. When it resumes after an interrupt, `workflow_run.status_running` might not be sent either. A widget driven only by those two events can show a stale state.

The end of the run is affected too. The agent normally gets a turn to read how a run ended, but after an interrupt that turn might not come. Either send a `user.message`, or read the `result` field of `workflow_run.status_ended` in your own code.